`inference_geo` decides where Claude model inference runs, and the place a developer sets it depends on the product. With the Messages API, it goes on each `POST /v1/messages` request, or the workspace supplies a default. With Claude Managed Agents, it is pinned in the agent's model configuration, and a single session can override that pin when the session is created. In both products the available values are `"us"` and `"global"`.